**Can't find any event with "domain" in its name. How does Claude Tag log domain entry changes on a Bundle?**

The Activity Feed treats a domain entry as a proxy rule, so search for rule events. Adding an entry records `ccr_agent_proxy_rule_created`, changing it records `ccr_agent_proxy_rule_updated`, and deleting it records `ccr_agent_proxy_rule_deleted`. On each, `rule_id` holds the entry's `id`.

Bundle credentials trigger these same event types. A domain entry's event leaves `injected_credential_id` unset, since that field names a credential. The Claude Tag API, which is in beta, can be used by Claude Enterprise organizations only.